**Two teammates, two Atlas keys, two different hosts**

Two developers on the same project may each create a credential in MongoDB Atlas for Voyage AI embeddings and still need different hosts. The first developer's key has no geographic scope, so calls made with it go to `ai.mongodb.com`. The second developer's key is tied to a geography, and its calls are meant for that geography's own endpoint. What separates the two cases is the scope of the model API key, so a shared configuration file should not assume `ai.mongodb.com` until the scope of the key in use is known.